Where a piece of Managed Agents work happens decides which OpenTelemetry feature reports it. Requests sent by your code are traced by the Anthropic SDK, and so are tools executed by the session tool runner or the self-hosted sandbox's environment worker in the Python, TypeScript, and Go SDKs. That is SDK tracing. The session, the agent's model requests, and any tool that the API runs fall outside it, and seeing them requires API tracing.